Local session endpoints are the Compliance API route to transcripts of sessions that ran on users' machines. They cover Cowork, Claude Code, Claude Science, Claude for Microsoft 365, Claude in Chrome, and the Claude add-ins for Google Docs, Google Sheets, and Google Slides. Capture happens while the user is signed in with a Claude Enterprise account. Calling these endpoints takes a Compliance Access Key with the relevant scope.